Lucía, a QA lead, would like her agent to start digging into early failures while a long regression suite is still running. Her only idea so far is one giant call that stays open until the end.

The Model Context Protocol (MCP) Tasks proposal, SEP-1686, created 2025-10-20, described the same obstacle in Amazon's internal test infrastructure. Its MCP server could not run a suite and stream the logs simultaneously without a single hours-long tool call, which would time out on the client or the server. Agents therefore could not examine failures until the whole suite finished, possibly hours later.

Tasks wrap a request so that it can be polled and its result fetched later, which helps Lucía only partly: SEP-1686 enabled polling but did not fully support this case. It records the experimental `2025-11-25` feature; the draft specification moves tasks into the `io.modelcontextprotocol/tasks` extension (SEP-2663).